Mika runs a small design studio and keeps her business records in freee. She already uses Claude and wonders whether she can work with those records from a conversation, describing what she wants in ordinary sentences.

The freee plugin is built for this. It is listed in the Claude marketplace at claude.com/marketplace/plugins/freee-connector, and it connects freee's products to Claude. The listing sums up its purpose as "Draft, register, and analyze data across freee products", all done through natural conversation. For Mika that covers three kinds of work: preparing a draft, getting data entered into freee, and examining data that is already there.

To start, she opens the listing and selects "Add to Claude". The same page cautions that plugins should come only from trusted developers, since Anthropic does not control which tools developers make available.